**Q: Forty customers linked to our app last month, and today I enabled Offline access. Should I unlink them so they can start fresh?**

Don't unlink anyone. With Claude's Linked billing beta, customers who linked while **Offline access** was off never gave you a refresh token, and enabling the setting doesn't change that. Each of the forty must approve again: send them through the same approval as the first time, using their existing user profile and asking for `billing:attribution offline_access`. Afterward, replace the stored connection ID with the new one that the code exchange returns. On a new app, turning on **Offline access** before any customer links avoids this second round.